An account executive named Dana wants a status check on a customer, and she wants her solutions engineer to see the answer too. Her habit is to look things up privately and retype a summary for the group, which is slow and drops details.

With Claude Tag, the request is an ordinary Slack message that Dana pastes in the account or deal channel. Claude then draws on two places: the CRM connected to the channel, and the discussion in the channel itself. While it works, Claude posts progress in that thread, and the finished result lands in the same thread, so the question and the answer sit together where the team is talking. What comes back depends on the prompt. It might be one account's state, a pre-call brief, or a scheduled pipeline digest. The channel must have a Go-to-market connection such as Salesforce, HubSpot or Gong.